The event history of a Claude Managed Agents (beta) session is the recovery source when a stream drops in the middle of an event delta preview, the live rendering of text that the model is still generating. Deltas are not replayed, so the client takes two steps. It reopens the stream, and it lists the history:

```
GET /v1/sessions/{session_id}/events
```

Any buffered events emitted during the disconnection appear there, among them the `agent.message` that the interrupted preview was waiting for.